Scheduling and messaging each have one included MCP server in the Operations plugin that Anthropic publishes in its knowledge-work-plugins repository. Google Calendar covers the first and Slack covers the second. Microsoft products appear as the other options in both cases: Microsoft 365 for calendars and Microsoft Teams for chat. Plugin files refer to these two connector categories as `~~calendar` and `~~chat`.